**The Docker Compose stop-and-recreate command for an MCP tunnel**

The stop-and-recreate command applies edits in `config/` to a Claude Enterprise MCP tunnel on Docker Compose. Run it from the install's deployment directory:

```bash
docker compose stop tunnel-client &&
  docker compose up -d --force-recreate mcp-proxy tunnel-client &&
  sleep 5 && docker compose logs mcp-proxy
```

It stops the tunnel client, creates the proxy (`mcp-proxy`) and tunnel client (`tunnel-client`) containers again as a pair, waits 5 seconds and prints the proxy's log. The pairing matters because a restart of the proxy by itself can cut calls that are still open.